**Can a developer dodge our Enterprise Admin Console hooks by logging out?**

*Someone also mentioned a `--bare` flag.*

Yes to both, unless you close them off. A developer who signs out, or who launches `claude` with `--bare`, runs Claude Code in the terminal without the hooks you deliver from the console.

Requiring the sign-in through managed settings shuts both routes. With that requirement in place, Claude Code refuses `claude --bare`. It also refuses to open a session on a cloud provider or a gateway for a developer who isn't signed in. These aren't the only ways around your console settings, so requiring sign-in handles these two cases rather than every possible one.